**Does `computer_20251124` work with Claude Sonnet 5.6?**

*We run a computer use agent on Amazon Bedrock with Claude Sonnet 5.5 and the `computer_20251124` tool. I was hoping the upgrade is only a model ID change.*

It takes more than that. Claude Sonnet 5.5 accepts `computer_20251124` on Amazon Bedrock, but Claude Sonnet 5.6 answers a request containing that tool with a 400 error. Computer use on Claude Sonnet 5.6 requires the `computer_toolset_20260801` toolset. Move to the toolset and update your agent loop to match. Since this changes your tools, start using it in new conversations: on Claude Sonnet 5.6, changed tools before a returned thinking block can trigger the "bound to a different conversation" 400 error.